After adding prompt caching to a home-brewing advice bot, its developer has three questions. Is the cache being hit? What are the current limits? Can a deploy script read them without anyone opening a browser?

Claude Platform answers each in a different place. The Usage page in the Claude Console (`platform.claude.com/spending/api-usage`) is where to monitor the cache hit rate and tune the caching strategy. That matters because tokens read from the cache don't count toward the default input tokens per minute limit.

The Rate limits page (`platform.claude.com/spending/rate-limits`) shows the organization's current limits. For the deploy script, the Rate Limits API is the tool: it reads limits in code and also sets workspace limits.